So that the decision on infringement stays with the attorney, Claude is instructed to sort factors into three groups (favoring the senior party, favoring the accused, or mixed) and to stop there. Uncertainty is handled by raising a flag, never by reaching a conclusion. The resulting memo carries a work-product header chosen per role and is saved in either the matter folder or the practice outputs folder. These rules define the deliverable of Anthropic's infringement-triage skill in the ip-legal plugin of claude-for-legal.